Mei volunteers for a community gardening group that has its own Slack workspace with the Claude app installed. She sends `@Claude` a direct message about planting schedules, then tries mentioning it in a channel. Both times, the answer says the workspace isn't set up for Claude Tag.

Her messages aren't the problem. The earlier Claude in Slack app is retired, and in a Slack workspace that no Claude organization has paired, anyone who mentions or messages `@Claude` gets a reply saying the workspace isn't set up for Claude Tag. Retrying or rewording won't change the reply. An admin of a Claude organization needs to open `claude.ai/admin-settings/claude-tag` and run setup to pair the workspace. Once it is paired, channels and linked-user DMs answer with the New version by default.